**How to branch on an OAuth check from a Java, PHP, Rust or C# backend**

Goal: decide whether to ask an end user to sign in again after an `mcp_oauth` credential fails to refresh. The credential lives in a Claude Managed Agents vault, a per-user credential collection that is in beta under the `managed-agents-2026-04-01` header.

**Step 1. Collect the vault ID and the credential ID.** The underlying REST route uses both:

```
POST /v1/vaults/{vault_id}/credentials/{credential_id}/mcp_oauth_validate
```

**Step 2. Call the method for your SDK.** Arguments are elided here.

- Java: `client.beta().vaults().credentials().mcpOAuthValidate(...)`
- PHP: `$client->beta->vaults->credentials->mcpOAuthValidate(...)`
- Rust: `client.beta().vaults().credentials().mcp_oauth_validate(...)`
- C#: `client.Beta.Vaults.Credentials.McpOAuthValidate(...)`

Java and Rust chain the same accessor methods and differ only in the final name, which is camel case in Java and snake case in Rust. PHP shares Java's method name but reaches it through properties. C# capitalizes every segment after `client`.

**Step 3. Read the top-level status.** The response has `type` set to `vault_credential_validation`. Its `status` field (`Status` in C#) takes one of three values, and each one leads to a different branch:

1. `valid` means that the token works. Do nothing.
2. `invalid` means that the grant is gone or the OAuth server rejected the refresh with a 4xx. Send the end user through authorization again.
3. `unknown` means a transient error: a 5xx, a 429 or a network failure. Wait, then retry.

**Step 4. Handle 429 correctly.** A 429 is numerically a 4xx code, yet the platform reports it under `unknown`. Branching on `status` instead of on raw HTTP codes keeps a rate-limited user from receiving a needless sign-in prompt.

For logging, the same object offers `mcp_probe`, which includes the failed MCP handshake step, and `refresh`, which includes the outcome of the attempted refresh.